**Rolling a tighter tool set out to everything that uses an agent**

Removing a tool from an agent on Claude Managed Agents (beta) does not by itself change the places that refer to an older version of that agent. If a lead agent hands work to a writer agent and you restrict the writer, the lead continues to use the version it chose earlier until you update the lead. Deployments behave likewise until you repoint them. After an update, check every deployment and every agent that names the changed one in the `predefined_agents` list of its `subagents` or `workflows`.